Host-profile sign-in is how the Claude Code engine in a Claude Desktop SSH remote session can authenticate to Amazon Bedrock: it uses the AWS profile on the host that carries the configured profile name. The feature needs Claude Desktop 7.37095.0 or later and has no configuration key of its own. It applies to every Linux or macOS host that `sshHostAllowlist` allows. A profile with the configured name that already exists on a host is used as it is, so administrators should check existing hosts before they update Claude Desktop.